# Code review: stopping the Claude Approvals check from blocking

**Context.** Claude Approvals is a check on GitHub pull requests that reports who still has to approve. This team wants to keep it running in a repository without letting it block merges. The pull request adds one line to the root policy file:

```yaml
# .claude/approvals.yml
version: 1
mode: observe
```

**Comment 1: order.** Before this merges, stop requiring **Claude Approvals** on branches other than the default branch. That step comes first.

**Comment 2: coverage.** `mode: observe` has to go into every policy file in the repository, and this diff edits only the root one. A file with no `mode` line is enforced, so check for others.

**Comment 3: organization policy.** We have one, and editing this repository doesn't exclude us from it. Open a change in the policy's config repository that adds this entry to the `paths` of every organization rule, with our repository in place of `<repository>`:

```yaml
"!org:<repository>/**"
```

Adding it to only some of the rules isn't enough.

**Comment 4: cost.** With all of this done, the check normally stops blocking. Approvals stays on, though, so classifiers such as `claude/code_review` still run and still bill.

**Comment 5: alternative.** If the real goal is Approvals off for this repository, we can do that without an Owner or a Claude Ship admin. Delete every policy file from the default branch and add the same exclusion to each organization rule. That route has its own order: turn on stale approval dismissal, stop requiring the check in each rule and ruleset, turn Approvals off, and dismiss Claude's reviews.